**Shutting down a Windows Zoom Meeting SDK app in order**

Releasing Zoom Meeting SDK resources on Windows follows three stages. Raw data subscriptions go first, with `unSubscribe()` called on `videoHelper` and then on `audioHelper`. Services come next, through `DestroyAuthService(authService)` followed by `DestroyMeetingService(meetingService)`. The final call is `CleanUPSDK()`. All four pointers are handled the same way: a null check guards the call, and the pointer is cleared once the call is done. The auth service step shows the shape:

```cpp
if (authService) {
    DestroyAuthService(authService);
    authService = nullptr;
}
```

The partner-built Zoom plugin in anthropics/knowledge-work-plugins wraps this sequence in one function, `CleanSDK()`, in its Meeting SDK Windows reference.